A text-adventure game uses Claude as narrator, with tools for inventory and map state. Players want the story to appear as it is written, and sessions run so long that the history has to be condensed. The developer suspects that either need forces a hand-written loop.

The Claude SDK tool runner (beta) supports both streaming and compaction. There are two ways to compact, and each has its own beta:

| Approach | Beta | How |
|---|---|---|
| Server-side compaction | `compact-2026-01-12` | A `compact_20260112` edit in `context_management` |
| Compaction when you choose | `compact-2026-09-04` | `compact_before_next_turn()` (`anthropic` 1.7.0 and later) or `compactBeforeNextTurn()` (`@anthropic-ai/sdk` 0.127.0 and later) |

The second approach suits a game that wants to condense at the end of a chapter. Before adopting it, check the Availability section of the compaction-on-demand page in the Claude Platform docs, which names its models and platforms.